If subagents take up a large share of token use in a harness that already encourages delegation, and Claude Fable 5.2 is starting more of them than needed, begin by reading the system prompt, skills, and agent files for instructions to delegate. Those lines get reviewed first. The next lever is a new description for the subagent tool. Where the existing description is plain and no other prompt asks the model to delegate, that rewrite is likely unnecessary.